**I heard Claude Code can write JavaScript to batch its tool calls. Is there anything I should check before I try it?**

Check your version first. The feature is Code Mode, an experimental option in which Claude writes JavaScript that makes several tool calls in one step. Run `claude --version` and compare the result with what your setup needs. The baseline is Claude Code v2.1.323, and some setups need a newer one: using a cloud provider such as Amazon Bedrock requires v2.1.331 or later, for example. If yours is older, update:

```bash
claude --version
claude update
```

On the `stable` release channel, the update may stop short of the version you need. You then have two options: wait until `stable` catches up, or switch to the `latest` channel.